Reaching HubSpot's API to schedule social posts takes two pieces of connection detail: an address and a credential. The credential is a Bearer token, either an OAuth 2.0 token or a private app token. The address is the base URL `https://api.hubapi.com`. Both are specified for HubSpot social staging, a path limited to Marketing Hub Professional or higher, in the social-content-engine skill of Anthropic's Small Business plugin.